**Q: How does the legal-clinic client-intake skill rank new matters by urgency?**

The `/legal-clinic:client-intake` skill, part of the legal-clinic plugin in Anthropic's claude-for-legal repository, assigns one of four triage classifications in Step 5:

- **Urgent:** a deadline falls within days, there is a safety issue, or irreversible harm is imminent.
- **Time-sensitive:** a deadline falls within weeks, and harm is ongoing but not immediately irreversible.
- **Standard:** there is no immediate deadline, so the matter can queue normally.
- **May be out of scope:** the issue is outside the clinic's practice areas and is flagged for referral assessment.

The label is only an input to triage. It does not decide whether the clinic accepts the case, even when the label is May be out of scope.